`plugins/hookify/examples/console-log-warning.local.md` is an example rule file in the hookify plugin, part of the GitHub repository anthropics/claude-plugins-official. Hookify lets users create hooks as markdown configuration files that define a pattern to watch for and a message to show when that pattern matches. This example defines a rule named `warn-console-log`, and its job is to give a warning when a `console.log` statement is being added.